**Q: Which contract, document, research and e-discovery tools does Claude connect to?**

Anthropic's guide to Claude for the legal industry lists the connectors it considers most relevant to legal organizations. A connector gives Claude access to a specific data source over the Model Context Protocol (MCP). For these kinds of work, the list includes:

- **Contract lifecycle and drafting:** Docusign, Ironclad, Definely
- **Document management:** iManage, NetDocuments
- **Legal research and case law:** Trellis, Midpage
- **Deal rooms and transaction documents:** Box, Datasite
- **E-discovery and review:** Everlaw, Relativity, Consilio

The guide's list also has categories for legal AI assistants, productivity and collaboration, and public service.